A platform team embeds Claude Code in its hosted coding product and gives every session its own config directory. Their cleanup tooling struggles because the folder that holds each session's history has a name built from whichever path the session started in.

By default, Claude Code derives that `<project>` directory name from the whole working directory path. To choose the name themselves, the team sets the `CLAUDE_CODE_PROJECT_DIR_NAME` environment variable alongside `CLAUDE_CONFIG_DIR`, the variable that moves storage off `~/.claude`. Claude Code then stores the session's transcripts and auto memory under the chosen name:

```bash
CLAUDE_CONFIG_DIR=/srv/tenant-a CLAUDE_CODE_PROJECT_DIR_NAME=work claude
```

This arrangement suits a host like theirs, which embeds Claude Code with one config directory per session. It requires Claude Code v2.1.234 or later, and the name is ignored when `CLAUDE_CONFIG_DIR` is unset.